**Q: I used Claude Instant 1.2 a long time ago and always figured Claude 3 Haiku was the same model under a new name. Was there a real difference?**

They were different models. The Claude documentation used in the Claude Cookbook guide "Retrieval augmented generation" (July 2, 2024) listed several ways in which Claude 3 Haiku differed from Claude Instant 1.2. Claude 3 Haiku had vision capabilities. It was faster and more performant, it was more intelligent, and it was more up to date than Claude Instant 1.2. This comparison dates from July 2024 and covers only those two models. Claude 3 Haiku was also the model that generated answers in the guide's recorded evaluation run.